**Q: Someone on my team insists Claude Opus 5.5 is already shut down now that Claude Opus 5.6 is out. How do I settle this, for this model or any other?**

Check the "Model deprecations" page on Claude Platform: https://platform.claude.com/docs/en/about-claude/model-deprecations. It lists the lifecycle status and retirement commitments for every Claude model, so the same link answers this question whichever model comes up.

On Claude Opus 5.5 (`claude-opus-5-5`), your teammate is mistaken. Its status is Active (legacy), and it is still available. It was released September 22, 2026, and its retirement commitment is "not sooner than September 22, 2027." That wording gives the earliest possible retirement date, not a scheduled shutdown day. Claude Opus 5.6 is the current Opus model, and Anthropic suggests that you consider migrating to it.